**Q: Drafting was always Wordsmith's flagship feature, and Claude just made it a bit better, correct?**

That has the history wrong. Anthropic's case study of Wordsmith, the AI legal technology company for in-house legal teams, describes the drafting capability as previously "fairly useless." After Wordsmith implemented Claude as the core of its drafting engine, drafting became the platform's most-used feature. The case study also reports a change in how often people used the product: usage frequency per user doubled within months of the upgrade. It does not name the Claude model version involved in that upgrade.